`self_hosted` environments in Claude Managed Agents take memory stores through the usual route: an entry in `resources[]` when the session is created. A memory store (public beta) is a collection of small text documents that persists across sessions. These environments accept `memory_store` and no other resource type, so `file` and `github_repository` resources cannot be attached there. Two platforms are exceptions: memory stores are not available on self-hosted environments on Claude Platform on AWS or on Claude Models on Google Cloud (Anthropic managed).